**Credentials and settings for deploying a Zoom Team Chat bot**

Moving a Zoom Team Chat bot to production calls for production credentials: a client ID, a client secret, the production Bot JID and a verification token, along with the account ID. These are stored as `ZOOM_CLIENT_ID`, `ZOOM_CLIENT_SECRET`, `ZOOM_BOT_JID`, `ZOOM_VERIFICATION_TOKEN` and `ZOOM_ACCOUNT_ID`. Two server settings accompany them:

```bash
PORT=4000
NODE_ENV=production
```

All seven lines sit in one file, the production `.env` shown in the chatbot setup example of the Zoom plugin, a partner-built plugin in Anthropic's knowledge-work-plugins repository.